Browsing the catalog, managing warehouses or managing users through the Snowflake SQL API v2 means running SQL: `SHOW`, `DESCRIBE`, `INFORMATION_SCHEMA` and `ACCOUNT_USAGE` queries are sent to `POST /api/v2/statements`. Only two other endpoints exist. `GET /api/v2/statements/{handle}` checks on a statement or retrieves what it returned, and `POST /api/v2/statements/{handle}/cancel` cancels it. The snowflake-api skill in Anthropic's claude-tag-plugins repository says of these three endpoints, "That's the whole surface."